`Couldn't load hooks from <path>`, `Failed to load hooks from <path>` and `Hook load failed` are Claude Code messages reporting that a plugin's hooks failed to load. They appear in the **Errors** tab of the `/plugin` panel or in the output of `claude plugin list`. Read the problem the message names and fix that, for example invalid JSON or a missing top-level `hooks` key.